Sofia builds the website for a cooking school and has an empty box on the class page where the live lesson should appear. She wants the shortest code that puts a meeting into it.

The Zoom plugin for Claude has a quick start for Component View, the embeddable option of the Zoom Meeting SDK for Web. It imports `ZoomMtgEmbedded`, creates a client, initializes it, and joins:

```javascript
import ZoomMtgEmbedded from '@zoom/meetingsdk/embedded';

const client = ZoomMtgEmbedded.createClient();

await client.init({
  zoomAppRoot: document.getElementById('meetingSDKElement'),
  language: 'en-US',
});

await client.join({
  sdkKey: SDK_KEY,
  signature: signature,
  meetingNumber: meetingNumber,
  userName: 'User',
  password: password,
});
```

`zoomAppRoot` takes a DOM element, so Sofia gives her empty box the id `meetingSDKElement`. The `init` call is awaited before `join`, which receives `sdkKey`, `signature`, `meetingNumber`, `userName` and `password`. The signature comes from an authentication backend.